A finance professor wants students to study two years of one company's sales, profits and business lines, and she asks which exhibits a generated preview would include on the fundamentals.

The earnings-preview-single skill, in the S&P Global plugin in Anthropic's anthropics/financial-services repository, starts its figures with four such exhibits. Figure 1 shows quarterly revenue and diluted EPS as a bar/line combo over 8 quarters. Figure 2 shows gross and operating margin trends, in percent, as a dual line chart over 8 quarters. Figure 3 shows revenue growth y/y % (year over year) as a bar chart with green/red conditional coloring. Figure 4 is a business segment revenue table with the columns Segment, Latest Q Rev ($M), % of Total and y/y Change. The skill requires all figures to be numbered sequentially, and every figure has a title and a source line.